**Q: What's on the sample exclusion list in the NIH-FDA Phase 2/3 protocol template?**

Section 5.2 of the template, which is part of the clinical-trial-protocol skill in Anthropic's anthropics/healthcare repository, gives eight example criteria as a guide to customize:

1. Current use of disallowed concomitant medications, which you specify
2. Presence of specific devices, such as a cardiac pacemaker
3. Pregnancy or lactation
4. Known allergic reactions to components of the study intervention
5. Febrile illness within a time frame to be specified
6. Treatment with another investigational drug or other intervention within a time frame to be specified
7. Current smoker or tobacco use within a time frame to be specified
8. Any physical or psychological condition or diagnosis, or physical exam finding, that precludes participation

The study intervention is the drug, biologic or device being studied.